**Making Claude prompts easier to maintain and debug**

A developer who wants a Claude prompt that is simpler to keep up and to troubleshoot can get there by giving the prompt visible structure. In a structured prompt, distinct portions are separated and labeled by what they hold, so code, documentation and interpolated data (values inserted into a template) each have their own marked place. Better maintainability and easier debugging are among the key benefits of this approach. The structure is added by wrapping sections in XML tags with descriptive names, for example `<my_code>` and `<docs>`.